**Practice problems: advisor tool agent loops, with solutions**

All four cases use the advisor tool on the Claude Messages API (beta header `advisor-tool-2026-03-01`), where an executor model can consult a stronger advisor model. A *nudge* is a user message, sent by your own loop, that reminds the executor to make that call.

**1.** An agent with an Opus executor seldom consults its advisor, and a teammate proposes a nudge.
*Solution.* Decline. Pass rates for Opus executors fell slightly under the nudge in Anthropic's testing, so Opus executors should not be nudged.

**2.** A Haiku agent's system prompt says to "reserve the advisor for genuine uncertainty". Which turn suits the reminder?
*Solution.* None does. The prompt asks for fewer calls and the reminder asks for more. With restraint language in place, the nudge is skipped entirely.

**3.** A Sonnet agent usually gathers context for eight turns before its first advisor call. Would a turn-2 nudge improve it?
*Solution.* No gain should be expected, since Sonnet pass rates did not measurably change in Anthropic's testing. There is also a risk: where the first call normally came at turn 7 or later, a turn-2 nudge correlated with a 3 to 4 percentage-point drop in task performance. The early call can precede reading the problem and displace a better-timed one. Any Sonnet nudge should be timed from measurements of the first call.

**4.** A response from a `claude-sonnet-5` executor stops with `max_tokens` and contains only text. List the ways forward.
*Solution.* Either remove the truncated assistant turn and retry with a higher `max_tokens`, or, because no `tool_use` block is present, keep the turn and add a new user message. Re-sending it as the last message is a prefill, which Claude 4.6 and later models reject.